**Q: Port-forwarding worked for my tests. What has to be in place before our external apps call the self-hosted Claude Managed Agents server on Kubernetes?**

TLS termination. The server speaks plain HTTP on port 8400, and each request from your applications carries the server API key. Before any client outside the cluster connects, place a load balancer or ingress that terminates TLS in front of the `cma-server` Service.

Configure it to leave traffic alone in four ways:

* Request paths and headers go through unchanged.
* Responses pass through unbuffered.
* No response is ever cached.
* A `POST` that a server already accepted is never resent.

It must also accept bodies up to 32 MiB (more for Files API uploads), use read timeouts of 2 minutes by default and 10 minutes for Git paths, and send traffic only to ready servers.